**Q: My Messages API tools use `strict: true`, and I limit Claude to one call per response. Will those settings carry over to programmatic tool calling?**

As of October 2026, neither one does. Programmatic tool calling, where Claude writes a script that calls your tools and the code execution tool runs it, has three limits to check first:

- It doesn't support tools marked `strict: true`.
- It doesn't support `disable_parallel_tool_use`, the `tool_choice` setting that limits Claude to one tool call in each response.
- `tool_choice` can't force Claude to call a tool from the script.

Review your tool definitions and request settings against that list before you turn the feature on. Check your model as well, because Claude Haiku 4.5 doesn't support programmatic tool calling.